Multi-turn conversations on the Claude API can include earlier thinking blocks, the content blocks that hold Claude's extended thinking, sent back in a later request. A PHP application doing this has to carry one opaque string on each block through without changing any character of it. In the Anthropic PHP SDK that string is the `signature` property of a `ThinkingBlock`, read as `$block->signature`.